A week after her company upgraded from a Team plan to an Enterprise plan, Priya, a product designer, found she could no longer open the site holding her old mockups. The site isn't due to close until December 14, 2026, so she suspected an outage.

The likelier cause is a setting. Standalone Claude Design (claude.ai/design) may be off for an organization or missing from a person's role, and this can happen after a Team-to-Enterprise upgrade. While it's off, no one can open it, move projects to Claude, or download them.

Priya can't fix this herself. An Owner turns the standalone version on in Organization settings > Claude Design. If the organization uses custom roles, the Owner also adds Claude Design [standalone] to the role of each person who needs access, including hers.